**Q: Say my email connection errors out halfway through a search with Anthropic's enterprise-search plugin. I'm assuming I still get whatever the other tools found, plus a heads-up about the gap. Is that correct?**

A: Yes. For partial results, meaning some connected sources failed, the plugin's search skill tells Claude to present the results from the successful sources and then add a note. That note names the sources it couldn't reach and states that the results come from the successful sources only. The template has bracketed parts for Claude to fill in:

```
[Results from successful sources]

Note: I couldn't reach [failed source(s)] during this search.
Results above are from [successful sources] only.
```

In your case, email would be named as the failed source.